An online bookstore's recommendation service has home-made backup logic wrapped around its Claude calls. The developer would like the server to take over that job and needs to know where this is possible.

Server-side `fallbacks` is the feature to look at, and it is in beta on the Claude API. The required beta depends on the form of the value. Setting `fallbacks` to `"default"` needs `server-side-fallback-2026-07-01`. The array form accepts either that beta or the earlier `server-side-fallback-2026-06-01`. Sending the July beta thus covers both forms.

Other platforms are more limited. Amazon Bedrock, Vertex AI and Microsoft Foundry do not support server-side `fallbacks`. Claude Platform on AWS is unconfirmed because the feature's docs page does not name it, so the SDK middleware should be used there. For the bookstore, the Claude API is the one platform with confirmed support.